New teammates on a Claude API project may hear "alias", "pinned snapshot" and "model ID" in the same meeting without knowing how each one works. Someone updating a configuration that names `claude-fable-5-1`, the Claude API model ID for Claude Fable 5.1, could have the same doubt. All three terms are explained together in the Claude Platform documentation, at https://platform.claude.com/docs/en/about-claude/models/model-ids-and-versions, on the page named "Model IDs and versioning".